Samir, a freelance developer building a booking assistant for a chain of gyms, is assembling a request in an HTTP client to remove an agent session on Amazon Bedrock. He has two empty header rows and would rather copy known values than guess at dates.

Anthropic's example request for the beta Delete Session (Amazon Bedrock) endpoint of the Claude API, `DELETE /anthropic/v1/sessions/{session_id}`, sends these two headers:

```bash
-H 'anthropic-version: 2026-10-21' \
-H 'anthropic-beta: managed-agents-2026-04-01'
```

The `anthropic-version` header is a string, set here to `2026-10-21`. The `anthropic-beta` header takes an array of AnthropicBeta values, and the example supplies `managed-agents-2026-04-01`. Both headers are optional on this endpoint. Samir copies them exactly, keeping the two dates distinct, before permanently deleting the Managed Agents session.